**Storing the answering model next to each saved reply**

*I persist chat replies and want to note when a backup model wrote one. TypeScript, `claude-fable-5-2`, beta `fallbacks` turned on. What's the right check?*

Look for a `fallback_message` entry in the usage iterations, confirm that the turn didn't end in a refusal, and only then read `response.model`:

```typescript
const fallbackRan = (response.usage.iterations ?? []).some(
  (entry) => entry.type === "fallback_message",
);
if (fallbackRan && response.stop_reason !== "refusal") {
  console.log(`Served by ${response.model}`);
}
```

The second condition is required. A fallback model that ran may also have declined, and in that case no model served the request. This Claude API pattern also works on sticky turns, which have no `fallback` block in `response.content`.